Whether an organization pays before or after its members go past their seat limits depends on which Claude plan it has. Seat-based Enterprise organizations are charged at month's end, and the charge reflects actual usage in that billing period. Owners on a Team plan buy a balance ahead of time and control it through spend limits. Both arrangements are the billing models for usage credits.